`streamStream()` on `$client->beta->sessions->events` opens the server-sent events (SSE) stream of a Claude Managed Agents session in the PHP SDK's beta interface. It takes the session ID first and returns a stream that a `foreach` loop iterates one event at a time. Once the loop has ended, `$stream->close()` closes it.

```php
$streamingClient = new GuzzleHttp\Client(['stream' => true]);

$stream = $client->beta->sessions->events->streamStream(
    $session->id,
    requestOptions: ['transporter' => $streamingClient],
);
foreach ($stream as $event) {
    if ($event->type === 'session.status_terminated') {
        break;
    }
    if ($event->type === 'session.status_idle' && $event->stopReason->type !== 'requires_action') {
        break;
    }
}
$stream->close();
```